Anthropic's data retention practices govern the requests that a custom Claude for iOS widget has already sent to Claude, and they continue to apply after you delete the widget. Those requests include safety checks, which Claude can run on a widget's actions. A custom widget is a Home Screen widget that Claude builds in a chat for iPhone or iPad, in beta on the Pro, Max, and Ultra plans.